Oskar builds tools for a paint shop and wants customers' color choices handled through a clickable widget in a chat. He has installed the `create-mcp-app` skill in Claude Code and is now hunting for a special command to activate it.

A plain request is enough. The skill is a folder of instructions and resources for building MCP Apps, interactive UI applications for the Model Context Protocol (MCP), and an AI coding agent with Skills support loads it when relevant. Oskar types:

```
Create an MCP App that displays a color picker
```

The agent recognizes that `create-mcp-app` applies, loads its instructions, and scaffolds a complete project with server, UI, and configuration files. Once the app is running and set up for testing, he starts a new chat and asks Claude to provide a color picker.